**The write limit in the Plugins API**

The write limit of the Plugins API is 60 requests per minute for each Claude Enterprise organization. These operations count as writes:

- creating a plugin or a plugin version
- changing the served version (the one members receive)
- deleting
- setting or removing an installation setting (who can use a plugin)
- updating a marketplace

A request over the limit returns `429 Too Many Requests` with a `retry-after` header that gives the seconds to wait.